**Q: I found a RUNBOOK.md under the Zoom plugin's Video SDK Android folder. Does the skill need that file in order to work?**

No. The Video SDK Android 5-Minute Preflight Runbook describes itself as an operational convention that is recommended, and says it is not a required skill file. The skill's entrypoint is `SKILL.md`.

The runbook lives at `partner-built/zoom-plugin/skills/video-sdk/android/RUNBOOK.md` in Anthropic's `anthropics/knowledge-work-plugins` GitHub repository. It belongs to the partner-built Zoom plugin, a Claude plugin for planning, building and debugging Zoom integrations. Its purpose is timing: you use it before deep debugging of a Zoom Video SDK integration on Android, as a short preflight pass over the basics.